**Q: In the Claude Cookbook stakeholder analysis, they must have written a custom prompt for customers, another for investors, and so on, right? How else would the answers be specific to each group?**

There is just one prompt. The parallelization example in the Python notebook "Basic workflows" (December 19, 2024), which processes independent inputs concurrently, applies this text unchanged to every stakeholder group:

```python
"""Analyze how market changes will impact this stakeholder group.
    Provide specific impacts and recommended actions.
    Format with clear sections and priorities."""
```

The prompt says "this stakeholder group" and names none. What changes between calls is the input appended to it: a short description of Customers, Employees, Investors or Suppliers with three concerns each. Picking a specialized prompt based on the input is a different workflow in the same notebook, called routing. Both are sample implementations, not production code.